The monthly bill surprised Chloe, who runs DevOps at a gaming studio. An automated security review runs Claude Code on Opus, and she can't tell which team or job accounts for the spending.

Claude Code and the Claude Console give her several levers. For automated workflows like security reviews, she can save money by switching from Opus to Sonnet with the model option:

```
claude --model <alias|name>
```

In the Console dashboard she can monitor usage and set appropriate rate limits. Workspaces in the Claude Console let her set more granular spend limits for different user groups, so each team can have its own cap. The Console also shows spend per API key, which lets Chloe see how much the key behind the security review costs.